**Can I switch on an error code for every compaction failure? And what's this 529 I sometimes get?**

Not for every one. With on-demand compaction on the Claude API (beta `compact-2026-09-04`), both the summarization request and later requests carrying the `compaction` block can fail. Most 400s come with a message explaining what to remove or resend. Only some add an `error.details.error_code` beginning with `compaction_`. Parameter errors, such as sending a field that can't go with `compaction`, have a message and no code, so your handler needs a fallback.

A 529 `overloaded_error` whose `error.details.error_code` is `compaction_unavailable` signals a temporary server problem. It can occur while the API produces a block or while it reads one you returned. Retry that request.